# Troubleshooting: finding a field in a Claude Code Usage Report record

These entries cover parsing mistakes with records from `GET /v1/organizations/usage_report/claude_code`, the Claude API's beta endpoint for daily Claude Code usage.

**Looking up `model` or `tokens` on a record fails.** Neither is a record-level field. A record in the `data` array has `actor`, `core_metrics`, `customer_type`, `date`, `is_remote`, `model_breakdown`, `organization_id`, `terminal_type` and `tool_actions`. Model data is inside the entries of `model_breakdown`, each made of `model`, `estimated_cost` and `tokens`:

```json
{
  "estimated_cost": {"amount": 186, "currency": "USD"},
  "model": "claude-opus-5-5",
  "tokens": {"cache_creation": 2340, "cache_read": 8790, "input": 45230, "output": 12450}
}
```

The `amount` here is in cents, so it equals $1.86.

**The parser breaks on `subscription_type`.** That field is optional, so the code has to tolerate its absence. Its values are `"enterprise"`, `"team"` or `null`, with `null` for API customers.

**Token totals look low.** Adding only `input` and `output` skips half of the categories. A model's `tokens` object has four counts, and `cache_creation` and `cache_read` are the other two.

**Indexing `tool_actions` by position fails.** Unlike `model_breakdown`, it is not an array. It is a map keyed by tool type, with keys such as `edit_tool`, `multi_edit_tool`, `notebook_edit_tool` and `write_tool`.

**The values under `tool_actions` are larger than 1 and do not look like rates.** They are counts of proposals. The entry `"edit_tool": {"accepted": 25, "rejected": 3}` means that the user accepted 25 proposed actions of that tool type and rejected 3. A percentage has to be calculated from the two numbers, here 25 of 28.